A lawyer who handles several separate matters asks for a post-closing status check and wonders how the tool decides whose files to use. His in-house colleague says she has never been asked about that.

Both experiences follow from one setting. The integration-management skill in the corporate-legal plugin (Anthropic's anthropics/claude-for-legal repository) tells Claude to check `## Matter workspaces` in the practice-level CLAUDE.md. For in-house users, `Enabled` defaults to `✗`, so the skill uses practice-level context and the matter machinery stays invisible.

When matter workspaces are enabled and no matter is active, Claude is to ask which matter applies. The lawyer either selects one or says `practice-level`:

```
/corporate-legal:matter-workspace switch <slug>
```

The skill also instructs Claude never to read another matter's files unless `Cross-matter context` is `on`.